A computer science student named Tomás is building a help desk feature for his university library's iPhone app. He wants to tell Zoom's software what the user is called and which folder to use for cached files, but he does not know where those settings belong.

They belong on a context object. The contact-center iOS lifecycle reference in the Zoom plugin, a partner-built Claude plugin in Anthropic's knowledge-work-plugins repository, gives three steps for context initialization in the Zoom Contact Center iOS SDK:

1. Create a `ZoomCCContext`.
2. Configure its user name, cache folder and optional share settings.
3. Set the context on `ZoomCCInterface.sharedInstance()`.

Tomás therefore sets the name and the cache folder in step two. He can leave out the share settings, because they are optional. He finishes by handing the configured context to `ZoomCCInterface.sharedInstance()`.